Using a second key with the C# AWS client for Claude calls for a second client. Cloud platform packages that depend on Anthropic C# SDK v13 ignore any `ApiKey` or `AuthToken` supplied through `WithOptions`, so their clients stay with the credentials from build time. This covers the Bedrock, Bedrock Mantle, Foundry, Google Cloud and AWS clients plus `AnthropicVertexClient`, most of which authenticate through the `Authorization` header. To switch keys, set `ApiKey` in `AwsClientOptions` and build a new `AnthropicAwsClient`.